**Q: I'm new to this. When the Verifiable React sample in anthropics/cwc-workshops talks about a "unit," what does a component actually have to declare?**

Each component or feature registers what the sample calls a VerifiableUnit. These live in `src/verify/specs/`, with one `.verify.ts` file per unit. A VerifiableUnit has three parts.

The first is a Zod schema for its props. The second is a set of fixtures, which are named, reproducible render configurations. A fixture can optionally include imperative `act()` steps that drive interaction with the rendered unit. The third part is its invariants, predicates that must hold over the mounted DOM. Put together, the schema describes valid input, the fixtures set up known states, and the invariants say what must be true of the result.